In an agent loop on the Claude API, text the model writes is billed first as output and then again as input on every turn that follows. The first charge carries the higher rate: on Claude Fable 5.2, Claude Fable 5.1, Claude Opus 5.5, Claude Sonnet 5.5 and Claude Haiku 5.5, an output token is priced at five times an input token. The way to shrink both charges is to ask for shorter answers.